Two partners at an architecture studio disagree about their WordPress site. One prefers the new popup because it drew more signups. The other suspects that many of those signups will never commission a building, and asks how the two versions should really be judged.

The WordPress Lead Generation & CRO - Automations.app plugin, listed in the Claude marketplace, has a stated yardstick for this. It compares results on qualified leads per 1,000 visitors, "not just clicks or signups," in the words of its listing. CRO in the name is short for conversion rate optimization.

Under that measure, the partners would look at how many qualified leads each version produced for every 1,000 people who visited. A popup with more signups could still come out behind if fewer of its leads qualified. Clicks and signups alone do not settle the comparison.